# Several MCP servers, one workflow

An AI application can connect to more than one Model Context Protocol (MCP) server and combine their specialized capabilities through a unified interface. Take a travel planner, under protocol version 2026-07-28, with three of them. The Travel Server handles flights, hotels and itineraries, the Weather Server supplies climate data and forecasts, and the Calendar/Email Server manages schedules and communications.

Servers offer three building blocks: prompts (instruction templates), resources (read-only data for context) and tools (functions that the model calls and the server runs). A single booking uses all three.

The user begins with the "Plan a vacation" prompt, then chooses resources by URI. These may come from different servers: `calendar://events/2027-06` belongs to the Calendar/Email Server, while `travel://preferences/europe` and `travel://past-trips/spain-2023` belong to the Travel Server. The application reads every selected resource first, gathering free dates, preferred airlines and past destinations as context. With that context in place, the model follows the prompt.

Research comes next. The model calls `searchFlights` and `searchHotels` on the Travel Server and `checkWeather` on the Weather Server. The prompt's origin doesn't confine the model to one server, since the application makes the tools of all three available.

The remaining calls carry out the plan: `bookVacation` books the flights and hotel, `createCalendarEvent` adds the trip to the calendar, and `sendEmail` sends a confirmation. The user stays involved in two ways. The application asks for approval where necessary, and a server can seek confirmation on its own through elicitation, as the Travel Server does when `bookVacation` asks the user to confirm the booking.